User, agent and session are the three levels at which a memory can be scoped when Claude stores information for later use through Mem0. Scoping here means attaching a memory to one of those units. This arrangement is described on the Claude marketplace page for Mem0, an integration whose purpose is to keep an agent's memory persistent across sessions.